**Two audiences, two pages from Chain 5**

One run of Chain 5 in the Claude for Manufacturing plugin ends with a page for each of two audiences. The Quality side is served by the page from `root-cause-capa`. The other page carries the sourcing signal together with the RFQ package and brings the chain to its close; the user places it as an artifact, and no system is written to. It is the Supply Chain command-center page, produced by the supplier-quote-request skill.